# How to get a first Claude response in a Swift app with ClaudeForFoundationModels

These steps add Claude to an app through Apple's Foundation Models framework. The `ClaudeForFoundationModels` package is a beta that targets the framework's server-side language model API from the OS 27 betas, so expect that APIs may change before general availability.

**1. Check the toolchain.** You need Xcode 27 (beta), and the app has to run on iOS 27, macOS 27, visionOS 27 or watchOS 27 (beta).

**2. Get a credential.** An API key covers simulator development, and these steps use one. The other option is an App Attest client ID from the Anthropic console.

**3. Add the package.** In `Package.swift`:

```swift
dependencies: [
  .package(url: "https://github.com/anthropics/ClaudeForFoundationModels.git", from: "0.1.0")
]
```

Xcode users can choose **File ▸ Add Package Dependencies…** and enter the same repository URL. Afterward, list `ClaudeForFoundationModels` among your target's dependencies.

**4. Import both modules and send a prompt.** Create a `ClaudeLanguageModel`, the package's entry point, and pass it to the framework's `LanguageModelSession`:

```swift
import FoundationModels
import ClaudeForFoundationModels

let model = ClaudeLanguageModel(
  name: .sonnet5,
  auth: .apiKey(ProcessInfo.processInfo.environment["ANTHROPIC_API_KEY"] ?? "")
)

let session = LanguageModelSession(model: model)
let response = try await session.respond(to: "Plan a 4-day trip to Buenos Aires.")
print(response.content)
```

Do not release an app with a bundled API key, because it is extractable.

**5. Try the bundled example if you have a macOS 27 host.** The repository's `Examples/ClaudeExample` is a command-line target. It streams a single chat turn through `LanguageModelSession` to the terminal and ends with the token usage:

```sh
ANTHROPIC_API_KEY=<key> swift run ClaudeExample "What should I see in Kyoto?"
```

The `--search` flag turns on server-side web search for that turn:

```sh
ANTHROPIC_API_KEY=<key> swift run ClaudeExample --search "Top spaceflight news this week?"
```